**Exporting Claude chat history when you mainly use a phone**

Someone who uses Claude on an iPhone or Android device and wants their chat history and user information cannot start the export in those mobile apps, because neither Claude for iOS nor Claude for Android supports running one. The request has to come from the web app or Claude Desktop. There, the user opens Settings > Privacy and clicks "Export data". Team and Enterprise members need an owner to have turned member exports on first.